**Which headers an internal gateway should pass along**

Hana administers her company's outbound API gateway, which drops every HTTP header that is not on an allowlist. A team is about to submit bulk Claude jobs through it, and she needs to know which Anthropic-specific header names to add.

The team will call the beta Create a Message Batch endpoint of the Message Batches API, `POST /v1/messages/batches`, which processes multiple Messages API requests at once. It accepts four optional headers:

- `anthropic-version`, a string
- `anthropic-beta`, an array of `AnthropicBeta` values
- `anthropic-user-profile-id`, a string
- `anthropic-workspace-id`, a string

Hana adds these four names so that the gateway forwards them when the team sets them. Since each is optional on this endpoint, her gateway rules should not reject a batch creation call merely because one of them is absent.